When your local `gh` CLI login reads a repository that the GitHub account linked to your Claude account can't, `/web-setup` in Claude Code connects the working login so that a pull request ultrareview can clone the repository. Installing the Claude GitHub app from https://github.com/apps/claude/installations/new is the other route, and the only one the message offers in sessions without `/web-setup`. After either change, start the review again. Both routes address the error `Your connected GitHub account can't see <owner>/<repo>`.